**I'm building a tool that creates Zoom Revenue Accelerator teams, renames them, moves them around and shares access between them. Do I need a separate scope for each of those?**

Three scopes cover all of it, according to the granular-scopes reference in the Zoom plugin from Anthropic's knowledge-work-plugins repository.

- `zra:write:team:admin` covers Create Team, Grant additional access to current team, and Grant additional access to target teams.
- `zra:update:team:admin` covers Update Team name and Move team to new parent.
- `zra:delete:team:admin` covers Delete Team, Remove additional access from current team, and Remove additional access from target teams.

Granting access therefore shares the write scope with team creation, and removing access shares the delete scope with team deletion. All three are listed only in `:admin` form.